Yuki, a QA tester, has just joined a release-planning channel. She heard that Claude can look at the company's GitLab in some channels but not all of them, and she was about to message an administrator to ask whether this channel is one of them.

She can ask Claude directly. Claude Tag's GitLab connector, which gives Claude access to GitLab through the GitLab API, can be on in every workspace and channel or limited to some. In the release-planning channel, Yuki sends:

```
@Claude what can you access from this channel?
```

In a channel where GitLab applies, the answer returns GitLab, which confirms that the connector is active there. The question concerns the channel in which it is asked, so Yuki sends it in the one where she plans to work with issues and merge requests.